**Attaching the native bridge after the Zoom campaign SDK is ready**

To attach Android handlers to `window.zoomCampaignSdk`, the Zoom plugin's Android virtual-agent example (in Anthropic's knowledge-work-plugins repository) puts two conditions ahead of the assignment. First, the `zoomCampaignSdk:ready` window event has to fire. Second, `window.zoomCampaignSdk` has to exist at that moment; if it does not, `native` is left unassigned.

```javascript
window.addEventListener('zoomCampaignSdk:ready', () => {
    if (window.zoomCampaignSdk) {
        window.zoomCampaignSdk.native = {
            exitHandler: { handle: function() { AndroidExit.handleExit(); } },
            commonHandler: { handle: function(e) { AndroidCommon.handleCommon(JSON.stringify(e)); } }
        };
    }
});
```

On the Kotlin side, this script is held in a string `js` prefixed with `javascript:` and executed in the WebView:

```kotlin
webView.loadUrl(js)
```

The function that builds and runs the string is `injectJavaScriptFunction()`.